**Are we stuck with typing a verification code when signing in to Microsoft Foundry from Claude Desktop on 3P?**

No, the code is only the default. The `inferenceFoundryAuthFlow` key, shown in the app as **Entra ID sign-in flow**, sets how Entra ID sign-in to Microsoft Foundry runs. It is an enum, available since version 1.19367.0, with three values:

- `device-code`: the user enters a code. This is the default when the key is unset.
- `browser`: sign-in runs in the system browser, with no code to enter.
- `broker`: sign-in runs through the operating system's identity broker, which does not work on Linux.

Each flow has its own requirement in the Entra ID app registration, so check the registration before you switch.